**Two values that restart a paused thread turn**

Two values from the most recent paused response are needed to get Claude going again on a message thread: the response's message ID and its resumption token. With the Claude API's Resumable Messages beta, they go into these fields:

```json
"messages": [],
"thread": { "type": "continue", "previous_message_id": "msg_01XFDUDYJgAACzvnptvVoYEL" },
"resumption": { "type": "enabled", "token": "Er0BCkYIBxgC..." }
```

Add `model` and `max_tokens` as usual, send nothing inside `messages`, and omit both `system` and `tools`. Include the `message-threads-2026-08-12` and `resumption-2026-10-08` beta headers. A request built this way is called a continue request.